**Q: Can I write a strict schema for the `safeguards` field in my gateway and reject anything unexpected?**

Avoid that. The `safeguards` field appears at the top level of the request body that Claude Desktop sends through your LLM gateway, and it describes the session so the model provider can review Auto mode actions. Its contents can differ from one Claude Desktop version to the next, so a fixed schema can stop matching after an update. Configure the gateway to accept unknown keys at any depth inside `safeguards` and forward the whole field unchanged.